**Values to expect when parsing a retention period**

Code that reads retention changes from the Compliance API call `GET /v1/compliance/activities` handles a small fixed set of values. The kind of data is `"chat"`, `"project"`, `"artifact_private"`, `"artifact_shared"` or `"all"`, and it is stored in `data_type`. The time scale is `"month"`, `"day"` or `"indefinite"`, stored in `timescale`. The numeric part, `duration`, falls between -2147483648 and 2147483647. Objects with these fields make up the `current_value` array of the `data_retention_periods` update in a `claude_organization_settings_updated` activity.